**Q: Our routing spreadsheet has no work center column. I assume data-consolidate in Claude for Manufacturing loads it anyway and fills the blank?**

No. The data-consolidate skill recognizes routings and operation actuals by their headers. A routing has to carry part, operation sequence, work center, and a setup and run standard. An operation-actuals file has to carry a production work order, an operation, and the hours booked against that operation. The full signatures are kept in the skill's `reference/join-keys.md`, under *Routings and operation actuals*. When a file resembles either type but lacks one of the signature columns, Claude treats it as unrecognized and names it. Your spreadsheet would be reported that way rather than loaded with the work center filled in.